A school district's lunch-menu tool writes dish descriptions with Claude in bulk. Its maintainer is adding an "abort job" endpoint in Go and types the call from intuition, passing only a context and the job's ID, since there seems to be nothing else to say about stopping a job.

That call is one argument short. `client.Messages.Batches.Cancel`, the Claude Go SDK method for canceling a Message Batches API job, takes three arguments in order: the context, the batch ID, and an `anthropic.MessageBatchCancelParams` struct. With no fields to set, the struct is still required and is passed empty:

```go
canceled, err := client.Messages.Batches.Cancel(ctx, batchID, anthropic.MessageBatchCancelParams{})
```

Here `batchID` is the ID the endpoint received. The same convention holds for the other batch methods that take an ID, as in `Get(ctx, id, anthropic.MessageBatchGetParams{})`.